Once a work item in a self-hosted Claude Managed Agents (beta) environment has been claimed, it can still be halted through the API. The caller needs the `environment_id` and the `work_id`, sends a `POST` to `/v1/environments/{environment_id}/work/{work_id}/stop`, and supplies the API key in the `x-api-key` header. That operation is called StopWork. Developers using the Python or TypeScript SDK call `client.beta.environments.work.stop` instead of building the request by hand.